"We use Claude through Google," says the ticket handed to a contractor who is packaging a Python tool that writes weather briefings for farmers. She needs the install command for the build script, and the ticket does not say enough to pick it.

There are two Google Cloud offerings, and the Anthropic Python SDK has a different pip extra (the bracketed name after the package) for each. The deciding detail is who manages the offering.

```bash
# Claude Models on Google Cloud (Google managed)
pip install "anthropic[vertex]"

# Claude Models on Google Cloud (Anthropic managed)
pip install "anthropic[google_cloud]"
```

If the team answers "Google managed," her script installs `anthropic[vertex]`. If the answer is "Anthropic managed," it installs `anthropic[google_cloud]`, written with an underscore.